A bug report or a third-party page is not enough backing for a statement about what an API does. Before wording like "the API rejects X" goes into a code comment, an error message or a pull request, the writer has to confirm it in the official API docs. That requirement is set by `CLAUDE.md`, the guide for human and AI contributors in the anthropic-sdk-rust repository.